Some settings are particular to a single social platform, such as the flairs available in a subreddit on Reddit or the playlists on YouTube. A Claude Code user who needs to find them can ask, for instance, which Reddit flairs a connected subreddit offers. The feature that answers is called platform-specific settings discovery, and it is part of Postiz, the social media automation plugin made by Nevo David.